Candidate miniprotein binders can be screened for sequence composition, for similarity to the target and its known partners, and for liabilities without spending any GPU time. These cheap checks work on `designs.csv`, the file into which candidate scores are merged, and they repeat each selection round on the CPU of the machine where Claude Code is running. They belong to the `binder-gauntlet` skill, and they form step 5, the in-loop checks, in the step catalogue of Binder Gauntlet, the de novo binder design guide in the anthropics/life-sciences repository on GitHub.